**Trading tokens and speed for intelligence in Claude Code**

Speed, token use and intelligence can be balanced in Claude Code through a setting called the effort level. Someone who wants quicker work with fewer tokens picks low, while someone willing to spend more tokens for more intelligence picks high. Medium, xhigh and max are also available. A developer who would rather not decide can select auto, which leaves the choice to Claude per request. All six levels are chosen by running `/effort`.